**Federation rule or API key: the order of preference**

Workload Identity Federation ranks first among the ways an application can authenticate to the Claude API for Claude Managed Agents (beta), provided the rule is enabled in one workspace only. An API key is the alternative where federation isn't possible, and it should be scoped to one workspace too. Users of Claude Models on Google Cloud (Anthropic managed) have an extra step: learn how access through Google Cloud IAM works before counting on workspaces to limit access.